Months after launch, a chess-coaching app has thousands of finished game reviews, each run as an agent session. A new engineer asks whether those transcripts still exist and what governs them.

They do exist. Sessions in Claude Managed Agents (beta) are stateful resources, and their history remains on Anthropic's servers until someone deletes the session. For that reason Managed Agents is not eligible for zero data retention (ZDR), with one exception: self-hosted Managed Agents under Legacy ZDR. Three things limit session history: the API keys for the workspace, the Developer and Admin roles in the Claude Console, and session deletion. For the chess team, that translates into reviewing who holds workspace keys, checking who has either Console role, and deleting the sessions for reviews that are no longer wanted.